**Stored names, data location, and CMEK**

A stored name is the repository name that a Claude Tag Bundle recorded at the last change to the list holding that repository. It influences when the Claude Tag API (beta, Claude Enterprise organizations only) accepts a former GitHub name. A request that changes nothing never updates stored names. A request that only removes entries doesn't update them either if the organization stores data outside the US, or if it uses, might use, or couldn't be checked for a customer-managed encryption key (CMEK).